**Tried the troubleshooting steps, cloud account still won't link. Who do I escalate to?**

Go to your Anthropic account team or to Anthropic support. Either one is a route for more help with linked cloud accounts in the Verification Portal, whether the account is an AWS account, a Google Cloud project, or an Azure subscription, and whether it fails to verify or fails to link.

The instructions for reaching support are at https://support.claude.com/en/articles/9015913-how-to-get-support. In your request, name your organization, give the ID of the cloud account, and quote the exact message that you got.